**Our proxy sees model strings like `claude-sonnet-4-5` and also dated ones. How do I work out which rate limit each request counts against?**

Use the `models` array on the `model_group` entries that the Claude Rate Limits API returns. It names every model ID and alias counted against that group, covering dated IDs such as `claude-sonnet-4-5-20250929` as well as undated aliases such as `claude-sonnet-4-5`. Any model string you pass to the Messages API shows up in exactly one `model_group` entry, so your proxy can build an unambiguous map from model string to group.

The array includes only models your organization has access to, which means two organizations may see different lists. If you manage several, build the map separately for each one.